**Fetch one federation issuer by ID, Claude API. Which endpoint?**

Send a GET request with the issuer's identifier in the path:

```
GET /v1/organizations/federation_issuers/{federation_issuer_id}
```

Replace `{federation_issuer_id}` with the ID of the issuer you want. This operation is called Get Federation Issuer, and it differs from the list operation, which is a GET to `/v1/organizations/federation_issuers` with no ID appended. Although it only retrieves an issuer, the call requires an OAuth access token with the `org:admin` scope. That token comes from `ant auth login --scope org:admin` or a workload identity federation rule, and Admin API keys are not accepted.